Two of the platforms that serve Claude have nearly the same name and exactly the same tracing coverage. A developer comparing them on OpenTelemetry, the vendor-neutral standard that most observability platforms support, finds the Messages API traceable on all models in both cases and no Managed Agents listing in either. They are nonetheless named as distinct platforms: Amazon Bedrock and Amazon Bedrock (bedrock-runtime).